**Continuing old chats and Cowork tasks on a new computer**

The first time you send a message in a chat or Cowork task that came from your old computer, Claude Desktop asks you to trust it: click **Trust and resume**, once for each one. What arrives depends on the date range chosen at export. Chats and tasks in that range come over, archived tasks too, together with attachments, output files, and the content Claude read from files and connectors. In Claude for Government, the export zip file is what carries them.